A volunteer helping with a charity's online gala needs a small dashboard that shows every admission issued so far and lets her open one to check its details. She has no need to issue or cancel anything.

For Zoom Events, the classic OAuth scopes reference in the Zoom plugin for Claude gives two read scopes, meaning named permissions for viewing data. `zoom_events_tickets:read` is described as "View event tickets and event ticket details", and `zoom_events_tickets:read:admin` as "View event tickets information". Their descriptions differ, but each is associated with the same two APIs: Get a ticket and List tickets. List tickets fills her dashboard's table, and Get a ticket serves the detail view. The plugin is partner-built and lives in Anthropic's anthropics/knowledge-work-plugins repository on GitHub.